**`billing_policy` with `bill_to: "user_profile"`**

`billing_policy` declares which organization is billed for a request to the Claude API's beta Messages endpoint. Setting `bill_to` to `"user_profile"` bills the customer behind the user profile named in the `anthropic-user-profile-id` header instead of your organization. The request is rejected, not billed to you, if that customer has not linked an Anthropic organization to the profile or has not allowed your organization to bill it.

```json
{
  "billing_policy": {"type": "billing_policy", "bill_to": "user_profile"}
}
```